**Decision guide: Verification Portal or Anthropic account team?**

Before an AWS account sends user profile IDs to Claude on Amazon Bedrock, or a Google Cloud project sends them to Claude Models on Google Cloud (Google managed), it has to be linked to the Anthropic organization that creates the user profiles. User profiles are per-end-customer records whose IDs travel with requests. Some linking tasks are self-service in the Verification Portal, and others need a person at Anthropic.

| Situation | Route |
|---|---|
| An unlinked AWS account, with no Enterprise Frontier Safeguards or zero data retention (ZDR) wanted, and room under the link limit | Link it from the Verification Portal, then tell your account team which accounts you linked. |
| An AWS account that should have Enterprise Frontier Safeguards or ZDR | Always start the link from AWS. Ask your account team how. |
| An account or project already linked to a different organization | The portal refuses it. Contact your account team to move it. |
| More accounts or projects than the portal allows | The portal caps the number of links. Contact your account team to link more. |

The third row matters whenever responsibilities shift. Suppose two business units each run an Anthropic organization, and one takes over the other's Google Cloud project. Linking the project to the new organization fails in the portal while the earlier link stands, and you can't unlink an account or project yourself. The move therefore goes through the account team.

That constraint makes the first choice of organization worth care. If you also serve end customers on the Claude API, create every user profile in the organization that serves them there, rather than in a new organization per platform or in one kept for your own usage.